Two separate lists answer the question of who to contact this week: keep-in-touch contacts that are overdue, and reminders for important dates that are coming up. Producing them is a read-only task. In the Bondery plugin, a personal relationship manager (PRM) listed in the Claude marketplace, these lists come from the skill called reach-out.